**Which library supplies HTTP objects that cross the SDK boundary**

Suppose a Python service talks to the Claude API and hands the SDK its own transport, or registers an event hook that inspects what the SDK sends and receives. On 0.x releases of `anthropic` those objects were `httpx` types. From 1.x onward that code breaks unless the objects come from the SDK's new HTTP library, and the same holds for auth flows. The fix at each of these sites is to import from `httpx2`, then list `httpx2>=2.0` among the project's dependencies since it is now imported directly.

```python
# 0.x
import httpx
# 1.x
import httpx2
```